# Worked example: Sentry arrives in the middle of an incident

A team has been discussing checkout failures in a thread since morning, with Claude Tag taking part as `@Claude`. At midday an administrator adds the Sentry connector, and it is on in the team's channel. The aim is what the connector is built for: letting Claude pull errors and stack traces from Sentry into incident threads.

Priya wants to confirm that the connector is live, so she starts a new thread in the same channel and asks:

```text
@Claude what can you access from this channel?
```

Sentry shows up in the reply, which tells her the connection works. She did nothing special to enable it, because new threads pick up the connector on their own.

The morning's thread needs one more step. It existed before the connector did, and in an existing thread you ask Claude to use the service by name. Priya goes back to it and writes:

```text
@Claude use Sentry to pull the stack trace for the checkout error into this thread
```

A teammate asks whether Claude is reading Sentry through Priya's account, since she made the request. It is not. Claude connects with its own credential, not a person's, and the connector calls Sentry's HTTP API rather than going through a member's personal claude.ai connector or an MCP server.